Two common exit tests in a Messages API tool loop, a check for `end_turn` and the condition below, stop too early once async tools are in use:

```python
while stop_reason == "tool_use"
```

On Claude Opus 4.8 and newer models, Claude can end its turn while a call is running, meaning that the call was answered with `status: "running"` and has no final result in `messages` yet. That is normal and doesn't end the work. The loop has to continue, wait for the call's result, and send it in a new `user` message.